# Decision guide: which compliance activity type answers the question?

The activity feed of the Compliance API, `GET /v1/compliance/activities`, accepts an `activity_types[]` filter. Picking the right value depends on what is being asked.

| Question | Activity type | Fields to read |
|---|---|---|
| Was a new Team or Enterprise subscription created? | `subscription_started` | `plan_type`, `seat_count`, `billing_interval` |
| Did a plan move up, for example from Team to Enterprise? | `subscription_upgraded` | `old_plan`, `new_plan` |
| Did a trusted device get a new key? | `trusted_device_credential_rotated` | `trusted_device_id` |
| Was an MCP tunnel archived? | `tunnel_archived` | `tunnel_id` |
| Was an access token for MCP tunnels revoked? | `tunnel_token_revoked` | `token_id`, `token_name` |

**New subscription or upgrade?** Choose `subscription_started` for the creation of a subscription. It can report the subscription type (such as team or enterprise) and the number of seats purchased. Choose `subscription_upgraded` for a change of plan: `old_plan` is the previous plan type and `new_plan` is the one after the upgrade. Every one of these subscription fields is optional and nullable.

**Tunnel or token?** Archiving concerns the tunnel itself, so `tunnel_archived` identifies it by `tunnel_id`. Revocation concerns an access token, so `tunnel_token_revoked` identifies it by `token_id`. The revocation can also show `token_name`, the name an administrator gave the token at creation, if one was given.

**Device key changes.** A trusted device is one that can confirm a user's identity for sensitive actions. When its identity-verification credential is rotated to a new key, `trusted_device_credential_rotated` names the device with an identifier like "tdev_...".